Rafael's merge gate kept reporting an Important bug that an automated commit had already fixed. The check run's title read `Code review skipped: PR Steward's own push`.

Code Review is the managed service that has Claude review GitHub pull requests, and PR Steward can push its own fix for an Important finding, meaning a bug to fix before merging. Under that title, the severity counts on the `Claude Code Review` check run are copied from the last review. They can include findings that PR Steward has since fixed, and they omit any problems in the commits that Code Review skipped.

To update the counts, Rafael posts `@claude review` as a top-level comment on the pull request. If his team wants those skipped commits reviewed before every merge, he makes the CI job fail whenever the check run has this title.